**Q: The long guide took three requests to generate. For the follow-up question, should my history hold three assistant messages, and does the last token go along?**

One assistant message, and no token. Resumable Messages (beta on the Claude API, header `resumption-2026-10-08`) treat all three responses as a single assistant turn. When the last one stops with a value such as `end_turn`, the turn is over. Add its `content` to the same `assistant` message that holds the earlier complete blocks, then send your next `user` message without a resumption token. The history has this order:

1. `user`: the original request
2. `assistant`: the complete blocks from all three responses
3. `user`: the follow-up question

One rare exception applies. In the case of `schema_enforcement_failed`, discard that response instead of adding it, and don't run its tool calls.